**Merge rules for `web_search` and `web_fetch` settings in a multiagent session**

`web_search` and `web_fetch` accept four web settings on the agent toolset of Claude Managed Agents (beta), and a multiagent session treats them in three different ways. For `allowed_domains`, the hosts a tool may reach, a host passes only when each applicable list covers it. For `blocked_domains`, the hosts a tool must avoid, the lists of all applicable agents add together. The other two settings, `max_content_tokens` (a cap on fetched page content for `web_fetch`) and `user_location` (localization for `web_search`), are never combined: a thread uses a single value.